**Q: I've got a rough idea for a Zoom app but honestly no clue which Zoom product to build on. Where do I begin with the Claude plugin?**

Begin with `/start`. In the Zoom plugin from Anthropic's `anthropics/knowledge-work-plugins` repository, that workflow takes a Zoom app idea and routes you to the right product and build path. You type the command followed by your idea in plain language, as in the README's example:

```text
/start Build an internal meeting assistant that joins calls, extracts action items, and stores summaries
```

`/start` is one of 15 explicit slash workflows the plugin offers. A slash workflow is a command you invoke by typing its name after a slash, and each one is implemented as a skill under the plugin's `skills/` directory.